`"plan"` is the Claude Agent SDK permission mode in which Claude explores and plans. Edits made with Claude's file tools go to your `canUseTool` callback, the application's tool approval callback, even when an allow rule matches them. Use it when Claude should produce a plan first, such as during code review or before a large change. The option is `permissionMode` in TypeScript. In Python:

```python
options = ClaudeAgentOptions(permission_mode="plan")
```